Six steps take an Android app from launch to the end of a Zoom meeting. The app boots and prechecks its permissions, initializes the SDK, and then authenticates for SDK access. Next it sends a request to join or start a meeting, handles events while the meeting runs, and finally leaves or ends the meeting and performs release and cleanup. This ordering is the "Core Sequence" of the Android Lifecycle Workflow for the Zoom Meeting SDK, found in the partner-built Zoom plugin for Claude in the GitHub repository anthropics/knowledge-work-plugins.